Lorenzo compares several models on the same refactoring task in Claude Code. He wants each run to start from the same built-in instructions, so that the choice of instructions doesn't vary along with the model.

`CLAUDE_CODE_SIMPLE_SYSTEM_PROMPT` chooses between Claude Code's full system prompt and a shorter one with abbreviated tool descriptions. When the variable is unset, the default depends on the model. A value of `1` uses the shorter prompt on any model. A value of `0`, `false`, `no`, or `off` uses the full prompt on any model, even where an experiment or server configuration would otherwise select the shorter one.

```bash
export CLAUDE_CODE_SIMPLE_SYSTEM_PROMPT=0
claude
```

Lorenzo loses no capabilities in either direction: both prompts keep the full tool set, hooks, MCP servers, and CLAUDE.md discovery.